**Q: New people on my team keep asking where things are and who to talk to. I'm new to agents myself. Is there a starting point for this in the Agent SDK workshop?**

The Onboarding buddy idea in Anthropic's Agent SDK workshop (anthropics/agent-sdk-workshop) matches your problem. Its job is to help new hires find docs, people and next steps.

It is one of the ideas that work with the workshop's existing tool library, so you don't need to add a tool. The library is grouped into tool categories, and the Onboarding buddy draws on three of them: `knowledge`, `schedule` and `memory`. The workshop pairs it with a single sub-agent, `researcher`.